**Calling Get Work Item with curl**

Get Work Item, a beta endpoint of the Claude API, is called at `api.anthropic.com` with a Claude API key sent as a bearer token. `$ENVIRONMENT_ID` holds the ID of the self-hosted environment and `$WORK_ID` holds the ID of the work item to retrieve.

```bash
curl https://api.anthropic.com/v1/environments/$ENVIRONMENT_ID/work/$WORK_ID \
    -H 'anthropic-version: 2026-10-21' \
    -H 'anthropic-beta: managed-agents-2026-04-01' \
    -H "Authorization: Bearer $ANTHROPIC_API_KEY"
```